Negative revenue, a percentage outside 0 to 100%, or a sudden unexplained spike or drop in a time series signals that results may not be plausible. So does a key figure that disagrees with a dashboard, an earlier report or finance data, a revenue total far from the expected ballpark, or a user count that departs from known figures. Boundary situations, including empty segments, zero-activity periods and new entities, also need a look. The `/validate-data` skill in Anthropic's knowledge-work-plugins data plugin groups these tests as the reasonableness checks of its pre-delivery QA checklist.